Customer service bots and content generation tools share a trait: what counts as the right response depends heavily on the type of request. Applications with that trait gain particular value from identifying the request type first and then handling it with a prompt or pipeline made for that type. Developers building with the Claude API know this approach as a routing workflow.